# Glossary: five terms you meet when calling Claude from a Foundation Models app

These terms belong to Claude for Foundation Models, a beta Swift package for iOS 27, macOS 27, visionOS 27 and watchOS 27 (also in beta) that plugs Claude into Apple's Foundation Models framework.

**Capabilities.** A description, attached to every `ClaudeModel` value, of what that model accepts. It spans five areas: sampling parameters, effort levels, adaptive thinking, structured output and image input. Compiled-in constants such as `.sonnet5` arrive with the correct description, so you write one yourself only for a model ID that has no constant.

**Effort level.** One of five settings: `low`, `medium`, `high`, `xhigh` or `max`. A `ClaudeModel` lists the ones its model takes, and the list can be empty because some models accept no effort setting. A request that carries no effort runs at the model's own default, which is not the same for every model.

**App Attest capability.** An Xcode setting, unrelated to model capabilities despite the shared word. You add it to the app target under **Signing & Capabilities** so the app can authenticate through Apple's App Attest service.

**Client ID.** The identifier of an app integration, which is the record that registers your app in the Claude Console. It begins with `clid_`, appears on the integration's **Overview** tab, and goes into the app's code:

```swift
ClaudeLanguageModel(
  name: .sonnet5,
  auth: .appAttest(clientID: "clid_...")
)
```

**Access token.** The credential Anthropic gives a device that passes App Attest. It is valid for 1 hour and only within the integration's workspace. Its holder can send messages and count tokens, and nothing else.